**`user_profile_not_billable`: the credential cause**

`403 user_profile_not_billable` from the Claude API points first at how the request authenticated. Linked billing, the Claude Platform beta feature for billing requests to a customer's Claude organization, accepts two credentials: your OAuth app's operator service account, or a customer's access token. Everything else is refused. Two examples are an API key that isn't bound to a service account and a service account that operates no OAuth app, such as an operator that you replaced. The fix is on your side: correct the request so that it uses an accepted credential.